**Naming an alias that routes to a different Claude model**

An alias called `acme-claude-sonnet-4-6` is handled as Claude Sonnet 4.6 by sessions in Claude Desktop on third-party (3P), and so is `acme-claude-sonnet-4.6` from version 4.16336.0 on. The version in the ID decides this, regardless of any mapping. If the alias actually routes to another model, choose an ID that has no version, such as `acme-claude-sonnet`. If the version in the ID is accurate, point the `inferenceModels` entry's `behavesAs` field, which names the Claude model behind an ID, at that same model.